An operations analyst at a car parts marketplace looks after a very large catalog. Anything done one item at a time is too slow for her, so when she reviews a search plugin for Claude she first looks for signs of bulk handling.

In Botify MCP, a Claude marketplace plugin that brings Botify search data into Claude, four of the 24 listed tools have names starting with `batch_`:

```
batch_run
batch_sample
batch_status
batch_cancel
```

So the batch group consists of run, sample, status and cancel. The listing names these four tools without stating what each accepts or how large a batch can be, which leaves those points for her to find out. She can see them alongside the other 20 tools at https://claude.com/marketplace/plugins/botify-mcp, where "Add to Claude" opens in a new tab.